**Q: My understanding is that Claude can only look up a contract in Chamelio if I already know its name. Is that right?**

No, a name is only one of two ways in. With the Chamelio connector, Claude can search contracts by name or by structured fields. Claude can also read three kinds of information about contracts: their extracted fields, their summaries and their attributes. Chamelio, which describes itself as an AI-native intelligence platform for in-house legal teams, illustrates contract search with the prompt "find our MSA with Acme and summarize the key terms," where MSA stands for master services agreement. These searches run as the signed-in Chamelio user.